A ticketing company tells its developer that nine out of ten seat-recommendation requests must finish within ten seconds. His habit so far has been to time three Claude API runs by hand and average them.

The requirement is a percentile target, and `/claude-api latency-optimize` accepts it directly:

```
/claude-api latency-optimize p90 under 10 s
```

The workflow takes the metric and the percentile from the user's own words. Here p90 means the time that 90 percent of tasks come in under. It then checks that the data can show that percentile, which depends on measuring enough tasks, and starts from the changes that move it.

Each result comes with a plain statement of whether the target is met. Once one meets it, going further is the developer's decision.